Disk planning is part of upgrading self-hosted Claude Managed Agents on Docker Compose from 0.16.0 or earlier. Every session's `/workspace` needs room, and it usually remains for 7 idle days. If that period is too long for your disk, put a shorter value such as `3d` in the `.env` file, under the variable `CMA_SANDBOX_WORKSPACE_KEEP`.